A translation agency's developer sees blank notes on signed-off Claude Enterprise security items and must decide whether to retry, change keys or accept the blank.

The Compliance API Security posture endpoint (`GET /v1/compliance/organizations/{organization_id}/security_posture`) explains a `null` `comment` through `comments_status`:

- `not_permitted`: the key holds neither `read:compliance_user_data` nor `read:org_audit`; every `comment` and `attested_by` is `null`.
- `requires_organization_key`: the key was not created in the organization, as with a parent-organization key. Retrying does not help.
- `available`: comments were read, so `null` means none exists or it was saved moments ago.
- `not_enabled`: the endpoint does not return comments for the organization.
- `unavailable`: comments could not be read; a later request might succeed, though some causes last until the customer acts.

More values can be added, and an unknown one is read as `unavailable`. The schema defines all five, but the endpoint returns no comments and gives `not_enabled` or `not_permitted`.